A QA engineer sees Claude Code refuse an ordinary test command during an unattended run. Nothing about the command looks dangerous, yet it was blocked, and the office proxy has been cutting long responses short all week.

His session uses auto mode with server-side classifier review, where the server checks actions and returns a verdict. When the server gives no verdict for an action, Claude Code denies that action rather than run it unreviewed.

On any connection, this happens when the response ends before the review results arrive, or when the results come in a form Claude Code can't read. An LLM gateway or proxy can cause either problem. On a direct connection to the Anthropic API there is one more cause: the server's check fails for the action, for example by timing out. Until the proxy is fixed, he can switch to Manual mode.